**I organize my whole Gmail inbox with labels and have done for years. How much of that can Claude handle through the Gmail connector?**

The Gmail connector in the Claude marketplace provides nine label tools. Three deal with the labels themselves: `create_label`, `delete_label` and `list_labels`. Four add or remove a label on mail, with separate versions for a single message and for a thread (a whole conversation): `label_message`, `label_thread`, `unlabel_message` and `unlabel_thread`. The remaining two are `apply_sensitive_message_label` and `apply_sensitive_thread_label`, which follow the same split between message and thread.